Server `instructions` in the Model Context Protocol (MCP, version 2026-07-28) take the form of a plain string in the `server/discover` result. This excerpt comes from a travel server:

```json
{
  "instructions": "Call searchFlights and searchHotels before bookVacation. Search results expire after 10 minutes."
}
```

The first sentence gives the model an ordering for three tools, and the second states a time limit on search results. The model may not see or follow the string, so the server's code has to enforce its limits.